The Common Room signals guide, a reference file of the Common Room plugin's account-research skill, explains several 3rd-party intent signals. Hiring for relevant roles is read as a growing team where budget exists. An announced funding round means new budget is likely available, and the guide suggests reaching out with congratulations. Company news or a mention in the press is described as a good hook for outreach.